`mcp-tunnel-setup` is the Job whose log explains a hook error during the Helm install of a Claude Enterprise MCP tunnel:

```bash
kubectl -n mcp-tunnel logs job/mcp-tunnel-setup
```

Look the error up among the setup errors, correct it, and run setup again. If the Job's pod never started, correct what `kubectl -n mcp-tunnel describe pod <pod>` names. Don't delete the `mcp-tunnel` Secret or its namespace: the Secret can hold a certificate authority (CA) that is already on the tunnel. Swap in your install name if it differs. Research preview tunnels need release 3.0.0 or later.